**What happens to my string between the moment I send it to Claude and the moment the model works on it?**

It gets encoded into tokens. The text you provide for Claude to evaluate is a series of characters, and that series is converted into a series of tokens for the model to process. Tokens are a language model's smallest individual units, and each can correspond to a word, a subword, a character, or even a byte in the case of Unicode. You normally won't see this step, because tokens are typically hidden when you interact with a model at the "text" level. They become relevant once you examine the model's exact inputs and outputs.